Rewording one line of a prompt is too small an edit to spend a round on in the example approach to hill-climbing a Claude-powered app on a fixed eval. Rounds go to bigger moves, such as adding a rule or rewriting a whole section. At the start, that approach also varies what it changes, moving among tool descriptions, the system prompt and `effort` to locate the headroom. The bar each candidate edit must be able to clear, so its effect is visible in the score, is the eval's noise floor.